# True or false: six claims about self-hosted workers

Each claim concerns workers that serve a `self_hosted` environment in Claude Managed Agents, a beta feature on the Claude API and Claude Platform on AWS. The flags belong to the `ant` CLI worker.

**1. "A session's tool calls run in parallel by default."**
False. `--max-concurrent-calls` defaults to `1`, so calls go one after another. A higher number allows concurrency under the same rules as in the SDK.

**2. "`-1` disables both the concurrency limit and the idle timeout."**
False. `-1` removes the limit for `--max-concurrent-calls`. For `--max-idle`, the value that turns off the timeout is `0`.

**3. "A session stopped with `requires_action` uses up the idle allowance."**
False. Idle time with that stop reason does not count toward `--max-idle`. Other idle time does, and after the default `60s`, `ant beta:worker run` exits or `ant beta:worker poll` proceeds to the next work item. A poller using an `--on-work` script ignores both this flag and `--max-concurrent-calls`.

**4. "Self-hosting always makes Managed Agents eligible for Zero Data Retention."**
False. Managed Agents is not eligible for ZDR, and the exception covers only self-hosted Managed Agents under Legacy ZDR.

**5. "Transcripts stay until they are deleted."**
True. Sessions are stateful resources, and their transcripts persist until you delete them.

**6. "`mkdir /workspace` prepares the working directory on a Mac."**
False. The command cannot succeed because the macOS root volume is read-only. Point the worker at a directory you can write to, for example a `workspace` directory in your home directory. Memory stores on macOS also call for preparing the host beforehand.